A drone survey company's file browser shows name, type, size and date for each file found in staff claude.ai chats. The date column throws a missing-key error on spreadsheets that Claude created, and the developer also wonders where the bytes are.

The Compliance API's Get chat messages response describes files without embedding them. In Anthropic's example, entries in both `files` and `generated_files` carry `id`, `filename`, `mime_type`, `size_bytes` and `md5`, while only the `files` entry adds `created_at`. A `generated_files` entry looks like this:

```json
{
  "id": "claude_gen_file_01TbR8wAcCeFhJkLnPqStUvX",
  "filename": "requirements_summary.csv",
  "mime_type": "text/csv",
  "size_bytes": 2048,
  "md5": "89968669461d95416549937168269d6b"
}
```

The browser should treat the date as optional and fetch content separately, passing the `id` to the content endpoint for that array. These endpoints are for Claude Enterprise organizations, with a Compliance Access Key scoped `read:compliance_user_data`.